**Q: A coworker told me to "just log in as admin and export the token." Is there an order to this? I don't want to break my usual Claude setup.**

There is an order. Open a shell that you keep for administration, since these `ant` CLI commands change environment variables, and run:

```bash
ant profile list
unset ANTHROPIC_API_KEY
ant auth login --profile admin --admin
export ANTHROPIC_AUTH_TOKEN=$(ant auth print-credentials \
  --profile admin --access-token)
```

The first line lists your profiles with an asterisk on the active one. Write that name down, because the login makes `admin` active and you will want to switch back. The `unset` stops the SDK and CLI from using your API key. The login, which needs the admin role in your Claude Console organization, requests the `org:admin` scope under a separate profile, and the last command exports the token.